Workload authorization grants, in the form that Anthropic signs, aren't available on a self-hosted Claude Managed Agents server. The server acts as its own token issuer. An application that relied on those grants on the hosted service should have the self-hosted server sign a token for each agent instead.